**Decision Guide: Choosing an Approach for a Production-Only Bug**

This guide draws on Anthropic's October 28, 2025 article "Fix software bugs faster with Claude."

**If the bug might be recreated on a developer's machine,** local reproduction offers breakpoints and step-through debugging. Anthropic cautions that many production issues depend on a mix of system load, third-party behavior and real user data that a staging environment can't replicate. Race conditions and performance problems are especially poor candidates, since they behave completely differently under artificial test conditions.

**If the logs are not enough,** a team can add instrumentation, that is, extra logging statements and observability improvements. The article credits this with valuable insights and lists the costs: production deployments introduce risk, debug logging impacts performance where traffic is high, and the loop of instrumenting, deploying and waiting for the failure to recur often extends debugging from hours to days.

**If the problem is architectural,** it may call for structured reasoning rather than direct debugging. Anthropic suggests prompts such as "Think through concurrency issues if two users trigger checkout simultaneously" and "What breaks if we shorten token expiry from 24 hours to 15 minutes?" It says Claude breaks such problems down systematically, identifies race conditions and suggests mitigation strategies.

**If the choice is between Claude tools,** the article presents two. Claude.ai is a free web interface, available from any browser, desktop or mobile, where pasting a stack trace or describing a bug returns hypotheses and investigation paths; the article names Claude Sonnet 4.5 as the model giving that analysis. Claude Code is a command line tool for agentic coding.